An admin at a publishing house wants to know how the marketing team used Claude during the spring campaign. He cares about that one group and those few weeks, and he has no need for a picture of the whole company's year.

A smart report in Claude Enterprise, which shows what a team gets done with Claude and what it costs, is scoped in just this way. Three choices define it: the team, the date range, and the products to include. The admin picks the marketing team, sets the range to the campaign weeks, and selects the products he wants covered. Claude then reads a sample of that team's transcripts and groups the work into workstreams, each with its spend.